A job seeker spends an hour refining a cover letter with Claude in a temporary conversation with a black border. He is about to close it and plans to return tomorrow for the final draft.

That plan would lose the letter. The black border marks an incognito chat, which isn't saved to chat history. Clicking the "x" in the upper right corner closes it, and once closed, an incognito chat cannot be reopened. The same applies when the chat is closed by accident.

Before clicking the "x", he should save the cover letter and any other important information somewhere outside the conversation, such as his own document. For work he expects to resume on another day, a regular chat suits him better because it stays in his history.